A bill cut to about 48% came with a score about 15 points lower in one single-attempt comparison on Anthropic's internal agentic-coding benchmark, where repository tests grade the work. The cheaper run solved 62.7% of tasks at $0.16 USD per attempt, against $0.33 USD for the model's default setting. The model was Claude Sonnet 5.5 with no advisor, and the change was lowering effort from its default `high` to `medium`.